**Why cloud variables don't arrive through the Kubernetes chart**

AWS, Google Cloud, and Azure variables are not passed along by the Kubernetes server chart for self-hosted Claude Managed Agents. Docker Compose installs work another way: there you hand the server every variable and file that the cloud credential involves. For a Kubernetes install whose model calls go to a cloud provider, the mechanism to use is that cloud's workload identity.